A real estate listing tool stops listening as soon as its agent goes quiet. Sometimes the description is finished, but other times the agent was only waiting for the tool's code to respond, and the rest of the work never reaches the screen.

In Claude Managed Agents (beta), the `session.status_idle` event covers both situations, and its `stop_reason` separates them. A `stop_reason.type` of `requires_action` means the session is waiting on the client, so the loop keeps streaming. On an idle event, the loop exits only for other values. In TypeScript, a plain `break` leaves just the `switch`, so the loop gets a label:

```typescript
const stream = await client.beta.sessions.events.stream(session.id);

loop: for await (const event of stream) {
  switch (event.type) {
    case "session.status_idle":
      if (event.stop_reason.type !== "requires_action") {
        break loop;
      }
      break;
  }
}
```

Here `break loop` ends the whole `for await` from inside the `switch`.